Replaying bug reports by hand eats hours for the maintainer of a 3D-printing troubleshooting assistant. She asks users to paste their chats, then tries to reproduce the bad advice and saves the good cases as tests.

Full content mode in Claude API OpenTelemetry tracing replaces that routine. A content mode decides whether spans (the steps of a trace) include model prompts and responses, and the default, Metadata only, omits them. With Full content she can read whole conversations, see why a run failed or was slow, and build evals from real traces. She selects it when adding a destination, or uses `content` when configuring the Anthropic SDK.

One check belongs before the switch. The observability platform then stores the prompts and responses under its own access and retention settings, so she should confirm that those settings meet her organization's requirements.